**How the QuickDesign CLI skill is laid out**

The QuickDesign CLI skill, shipped as the `quickdesign` plugin in Anthropic's claude-plugins-community GitHub repository, teaches Claude to generate images and videos through the `quickdesign` command-line tool. Its material is divided into four parts. `SKILL.md` holds the cardinal rules, the decision tree and navigation. The `references/` folder explains model-agnostic concepts, `pipelines/` describes multi-step workflows such as the canonical multi-segment talking-avatar method in `ugc-video.md`, and `models/` contains one card per model with its gotchas and prompt skeletons. Only the cardinal rules are meant to stay in Claude's active context at all times. For a specific request, Claude jumps straight to the file that covers it.

Several files in `references/` exist for special cases. When `spy brands --search` returns 0 results in the Spy Brands competitor ad library, `spybrands-add-on-miss.md` describes the recovery: confirm, resolve the Facebook page, then run `spy add`. A person working on claude.ai in the browser is served by `connecting-claude-ai-via-mcp.md`, which explains how to connect via MCP and what is available there as opposed to CLI-only. The `meta` commands are documented in `deploy-meta.md`; they publish designs as PAUSED Meta ads and supply insights, report and radar analytics.

The one-card-per-model layout also shapes how the skill grows. If a new model arrives that fits better than the current default, a new file goes into `models/<slug>.md`, with its format copied from any existing card. Cardinal rule #0, which names the default video model, and the decision tree are updated only if the newcomer becomes the new universal default.